An architecture-visualization studio is adding an internal settings screen where staff register callback URLs, review them, change them, remove them and renew the secret used for signing. On Claude Platform on AWS these callbacks are webhooks, and the screen's AWS IAM role needs one `aws-external-anthropic` action per button.

- Register: `POST /v1/webhooks` needs `CreateWebhook`.
- Show all: `GET /v1/webhooks` needs `ListWebhooks`.
- Show one: `GET /v1/webhooks/{id}` needs `GetWebhook`.
- Edit: `POST /v1/webhooks/{id}` needs `UpdateWebhook`.
- Remove: `DELETE /v1/webhooks/{id}` needs `DeleteWebhook`.
- Renew the secret: `POST /v1/webhooks/{id}/regenerate_signing_secret` needs `RotateWebhookSecret`.

The last pairing is easy to miss because the route says "regenerate" while the action says "Rotate". Regenerating the signing secret is not part of `UpdateWebhook`, so a role granted only the first five actions cannot use the renew button.